Before a worker can claim anything in self-hosted Claude Managed Agents (beta), it must know which queue to serve and prove that it may serve it. With the `ant` CLI, you can supply both answers through the worker host's environment and leave the flags off. `ANTHROPIC_ENVIRONMENT_ID` selects the queue and `ANTHROPIC_ENVIRONMENT_KEY` authenticates to it; their flag equivalents are `--environment-id` and `--environment-key`.

```bash
export ANTHROPIC_ENVIRONMENT_ID="..."
export ANTHROPIC_ENVIRONMENT_KEY="..."
ant beta:worker poll
```